An online bookstore runs services in several languages. Some pass the Claude API key in code and others rely on the environment, so the lead engineer asks which of them will send different headers after an upgrade.

In the Anthropic SDKs for API version `2026-10-21`, both routes change from `X-Api-Key` to `Authorization: Bearer <key>`. That covers the `ANTHROPIC_API_KEY` environment variable and each language's key option on the main Claude API client:

| SDK | Key option |
|---|---|
| Python | `api_key` |
| Ruby | `api_key:` |
| TypeScript, Java, PHP | `apiKey` |
| C# | `ApiKey` |
| Go | `option.WithAPIKey` |

Java's `anthropic.apiKey` system property is covered too.

`Authorization` is the header that the authentication token option already uses: `auth_token` in Python and Ruby, `authToken` in TypeScript, Java and PHP, and `AuthToken` in C#. A key and a token therefore go out under the same header name.